**Minimum Claude Code version for plugin evals**

General availability of Claude Code's plugin eval command starts at v2.1.269. On an earlier build, both `claude plugin eval` and `claude plugin eval init` stop with exit code 1 before they do any work. Run `claude --version` to see what you have, run `claude update`, and retry from a fresh session. The error that signals an outdated build is:

```text
`plugin eval` is currently in early access
```